**`role_ids` came back `null` from `anthropic_rbac_group`. So the group has no roles?**

Not necessarily. In the `anthropic_rbac_group` data source of the Anthropic Terraform provider (`anthropics/anthropic`, public beta), `role_ids` is a List of String containing the IDs of the RBAC (role-based access control) Roles attached to the group. A `null` value there means that role data was temporarily unavailable when the group was read. It says nothing about whether roles are attached.

`null` and an empty list are different results, and retrying the read is how you distinguish the temporary `null` from an empty list. Configuration that treats `null` as "no roles" can misreport a group that does have roles attached.